**What in Anthropic's autonomy prompt keeps Claude Fable 5.1 from restarting a service or editing a config on a hunch?**

The last paragraph of that system prompt block handles it:

```text
Before running a command that changes system state (such as restarts, deletes, or config edits), check that the evidence actually supports that specific action. A signal that pattern-matches to a known failure may have a different cause.
```

The rest of the block pushes Claude Fable 5.1 to proceed without asking on reversible steps that follow from the request. This paragraph adds an evidence check for commands that change system state. Suppose a timeout in the logs resembles one that a restart cured last month. The resemblance alone doesn't justify restarting, and the model is told to confirm first that the evidence points to that particular action.